Token use jumped last week at a restaurant-booking platform, and the on-call developer suspects two services, each of which calls Claude with its own key. He wants a report limited to those two.

The legacy Usage and Cost API's usage endpoint, available to Claude Console organizations, accepts `api_key_ids[]` and `workspace_ids[]`. Either parameter is repeated once per ID:

```bash
curl "https://api.anthropic.com/v1/organizations/usage_report/messages?\
starting_at=2025-01-01T00:00:00Z&\
ending_at=2025-01-08T00:00:00Z&\
api_key_ids[]=apikey_01Rj2N8SVvo6BePZj99NhmiT&\
api_key_ids[]=apikey_01ABC123DEF456GHI789JKL&\
workspace_ids[]=wrkspc_01JwQvzr7rXLA5AGx3HKfFUJ&\
bucket_width=1d" \
  -H "anthropic-version: 2026-10-21" \
  -H "x-api-key: $ANTHROPIC_ADMIN_KEY"
```

He gets the API key IDs from the List API Keys endpoint. Workspace IDs come from the List Workspaces endpoint or can be found in the Claude Console. The request itself authenticates with an Admin API credential, and a workspace-scoped key doesn't work. New integrations should target the Usage and Cost Analytics API (beta).